A platform developer is about to add helper agents to her app. She asks what the helpers keep to themselves, what they have in common, and whether she must listen on extra connections for their tool requests.

The multiagent setup in Part 2 of Anthropic's Ship Your First Managed Agent workshop shows the arrangement on Claude Managed Agents. An incident commander agent opens one thread per on-call page, and each thread is an investigator agent.

Each investigator has its own context and its own model setting. All the threads share one container. The investigators' custom tool calls arrive on the same event stream as the commander's, so her app receives tool calls from the commander and from all three investigators in one place.